The Explanatory Output Style plugin is a Claude Code plugin kept in the `plugins/explanatory-output-style` folder of Anthropic's `anthropics/claude-plugins-official` repository on GitHub. It recreates the Explanatory output style, a Claude Code setting that is now deprecated. The plugin is built as a SessionStart hook, meaning a hook that runs at the start of a session and adds context to it. The `/plugins` folder where it sits holds internal plugins that Anthropic develops and maintains.